`the worker host must make this mount path writable` is logged together with `cannot create the memory store's folder` when the user that runs a Claude Managed Agents (beta) self-hosted worker can't create directories under `/mnt/memory`. The SDK `EnvironmentWorker` (Python, TypeScript, Go) downloads each memory store to a folder under that path. This command resolves the message, with `<worker-user>` replaced by the account that runs the worker:

```
mkdir -p /mnt/memory && chown <worker-user> /mnt/memory
```